Coinbase's Agent Assist chatbot, a Claude-powered tool for human support agents, streamlines onboarding in three ways, according to Varsha Mahadevan, Senior Engineering Manager at Coinbase. It enables new agents to query knowledge bases, it offers multi-lingual support, and it efficiently processes a wide range of unstructured text inputs. Mahadevan, quoted in Anthropic's case study, said that new agents join weekly.